By default, a Claude Enterprise organization calling `GET /v1/organizations/spend_limits/effective` on the Claude API receives a row for each period that each member resolves a spend limit for. An administrator interested only in weekly limits can filter out the rest. The allowed periods are `"daily"`, `"weekly"` and `"monthly"`, up to 3 of them, and they go in the `period[]` query parameter of this List Effective Spend Limits endpoint, which excludes Claude Console organizations.